**Code review: a Java ticket summarizer on Amazon Bedrock's `bedrock-mantle` endpoint**

The pull request adds a Java SDK client for Claude in Amazon Bedrock and lists four follow-up tasks.

```java
AnthropicClient client = AnthropicOkHttpClient.builder()
    .backend(BedrockMantleBackend.fromEnv())
    .build();

Message message = client.messages().create(
    MessageCreateParams.builder()
        .model("anthropic.claude-sonnet-5")
        .maxTokens(1024)
        .addUserMessage("Summarize this ticket.")
        .build()
);
```

**The call itself: approved.** It uses the Messages API, which this endpoint serves at `/anthropic/v1/messages`. The team can later add prompt caching, thinking, citations or structured outputs. Resumable Messages is also an option, with the caveat that it is in beta.

**Follow-up 1, "submit the nightly backlog through Message Batches": blocked.** The Message Batches endpoint doesn't exist on `bedrock-mantle`.

**Follow-up 2, "list models at startup and pull spend reports": blocked.** The Models endpoint and the Usage and Cost endpoint are both unavailable here. The Admin and Compliance endpoints are absent as well, so please keep them out of later plans for this service.

**Follow-up 3, "add `fallbacks` to the request": change the approach.** The `fallbacks` parameter is server-side fallback, which `bedrock-mantle` doesn't provide. Use the client-side fallback pattern instead.

**Follow-up 4, "reach the ticket system through the MCP connector": blocked.** The MCP connector is one of three agent infrastructure features that this endpoint lacks. The other two are Agent Skills and programmatic tool calling, so neither can stand in for it.

Merge the client as it is, rewrite follow-up 3, and redesign follow-ups 1, 2 and 4 around what the Messages API offers on this endpoint.